**Q: How do I declare what inputs a one-click action takes in the email-agent demo? I'd like a dropdown and a default value.**

The action-creator skill in Anthropic's claude-agent-sdk-demos repository defines an action template's parameters with JSON Schema, in the config's `parameterSchema`. The schema has `type: "object"` and a `properties` map, where each parameter gets a `type` (string, number or boolean) and a `description`. An optional `default` supplies a default value, an optional `enum` list acts as a dropdown, and the `required` array names the mandatory parameters.

```typescript
parameterSchema: {
  type: "object",
  properties: {
    daysOld: {
      type: "number",
      description: "Number of days old",
      default: 30
    },
    priority: {
      type: "string",
      description: "Priority level",
      enum: ["P0 - Critical", "P1 - High", "P2 - Medium", "P3 - Low"]
    }
  },
  required: ["priority"]
}
```